**I'm new to Claude for Outlook. If the replies it drafts sound nothing like me, do I have to correct it from scratch every single time?**

No. Claude for Outlook, Anthropic's add-in for Microsoft Outlook, helps you catch up on unread email and draft replies, and an update announced on December 16, 2026 added a way to keep your style corrections. You can tell Claude when a draft doesn't match your writing style and then save that feedback for future email drafts.

Anthropic's own examples of such feedback are a draft that is too formal and a draft that is too long. If a reply comes back longer than you would write it, you can say so and save the comment for later drafts.